# Review comments: a thread pool that configures five groups at once

The submitted Python script uses the Plugins API (Claude Enterprise organizations only, Enterprise Admin API key with `write:plugins`) to give several groups the same installation setting, the value that controls who can use an organization-owned plugin.

```python
from concurrent.futures import ThreadPoolExecutor
import anthropic

client = anthropic.Anthropic()

def apply(group_id):
    return client.organization.plugins.installation_settings.update(
        group_id,
        plugin_id="plugin_01Hq3vX8kZcN2mB7pR4tY9wL",
        installation_preference="auto_install",
    )

with ThreadPoolExecutor(5) as pool:
    list(pool.map(apply, group_ids))
```

**Call shape: approved.** The target goes first as the positional argument, and `plugin_id` and `installation_preference` are keywords. The call maps to `POST /v1/organizations/plugins/{plugin_id}/installation_settings/{target}`, whose single, required body field accepts `required`, `auto_install`, `available` or `not_available`. It creates the setting or changes an existing value, then returns the setting.

**Concurrency: change requested.** All five writes address the same plugin. The server processes simultaneous writes for one plugin in sequence, and some may receive a `503` without being applied. Replace the pool with a loop:

```python
for group_id in group_ids:
    setting = apply(group_id)
    print(setting.plugin_id, setting.installation_preference)
```

If that `503` still appears, it carries `x-should-retry: true`. Wait one or two seconds and resend the write, which is safe to repeat. Rerunning the whole loop is also harmless, since writing a value that a target already holds changes nothing.

**Input: change requested.** Where does `group_ids` come from? Each entry must be a group that the organization can see in `GET /v1/organizations/rbac_groups`. A group outside that list produces `404`.

**Verification.** Do not confirm the result by watching the plugin's `updated_at`, which this change leaves alone. Use the returned setting; the change is also recorded on the Activity Feed.